`GetVideoConnQuality`, `GetAudioConnQuality` and `GetSharingConnQuality` are meeting service methods in the Zoom Meeting SDK for Windows. Each one reports connection quality for the local user only, as a `ConnectionQuality` enum value. All three take a boolean that selects the direction: `true` gives the quality of what the local user is sending, and `false` gives the quality of what the local user is receiving. The Zoom plugin's service quality example calls them on a pointer named `meetingService`:

```cpp
ConnectionQuality sentQuality = meetingService->GetAudioConnQuality(true);
ConnectionQuality receivedQuality = meetingService->GetAudioConnQuality(false);
```